**The `write:claude_code_managed_settings` scope**

`write:claude_code_managed_settings` is the scope that a key needs in order to call `POST /v1/organizations/claude_code/managed_settings/configuration`, the Claude API endpoint that updates an organization's Claude Code managed settings mode and RBAC Group order. The accepted credential is an organization-level Admin API key that holds this scope. The endpoint is part of the Claude Code Managed Settings API, a beta for Claude Enterprise organizations only, and also requires the header `anthropic-beta: ce-claude-code-managed-settings-2026-10-06`.